**Which team at Canto picked up AI tools first, and how did Canto measure whether they helped?**

Engineering was the early adopter, according to Wain Kellum, CEO of the digital asset management company Canto, in Anthropic's customer story about the company's use of Claude. Looking across the global engineering team, Kellum saw "a real disparity" in how engineers used the tools and in what they produced. Early adopters reached 3X the output in some cases, and Canto wanted that outcome for every engineer. Its engineering leaders developed and rolled out an impact score metric to measure productivity. Managers then used the metric to train and coach each engineering team on the best way to use skills and agents to get work done as quickly as possible.